**Plugins for sharing a Claude Code setup**

A plugin is a way to package a Claude Code setup so that a whole team can install it. The setup to package is one you trust. The Claude Academy course Claude Code in Action teaches this under verifying and sharing, for developers who want to move from single prompts to team-wide workflows.